**Schema caching in structured outputs**

The JSON schema in a Claude structured outputs request is cached temporarily for optimization, for up to 24 hours since its last use. This happens even though the prompts and outputs of the request are processed with zero data retention (ZDR). Strict tool use, enabled by `strict: true` on tools, falls under the same handling because it runs through the same grammar pipeline as JSON outputs.